A news publisher on AWS wants automatic alt text for its photo archive. The images are hosted online, many are large, and the developer would prefer not to write code that downloads and re-encodes each one.

Three AWS routes to Claude support vision (image input) on all models, under different rules. With the Messages API on Amazon Bedrock or Amazon Bedrock (bedrock-runtime), images must be base64 sources embedded in the request, each no more than 5 MB base64-encoded. Claude Platform on AWS has no base64-only restriction.

For this archive, Claude Platform on AWS is the match. The developer can point an `image` content block at a hosted photo using the `url` source type, provided an organization admin hasn't turned off **Allow images and PDFs by URL**, which is on by default. Either Bedrock route would require the encoding step.